**Q: I've deployed a few things on AWS before, and my habit is to pass the region on the command line instead of trusting my shell. Does that hold when configuring the runtime for Anthropic's Long-Horizon Coding Agent demo?**

A: Yes. For runtime creation and configuration, the deployment checklist in LEARNINGS.md of the archived anthropics/riv2025-long-horizon-coding-agent-demo repository says to always pass the region explicitly. You update the Bedrock AgentCore runtime's environment first and then check on the runtime:

```bash
make update-runtime-env AWS_REGION=<REGION>
make get-runtime
```

After `make get-runtime`, wait for `"status": "READY"`. LEARNINGS.md records a related problem with CDK: a shell session had `AWS_REGION` exported to a non-target region, and CDK tried to deploy there and failed with VPC-not-found errors.